`rendering/claude-artifact.md` is a file in the `k12-lesson-differentiation` skill, which lives in Anthropic's k12-teacher-skills repository and adapts an existing lesson into tiered versions. The skill turns to this file when its step 5b finds a Design type, the type from which a Design canvas is created. The file has Claude make one canvas per lesson. That canvas holds the lesson's Design pages as US-Letter pages, which the teacher edits in place in Claude and then exports as a PDF to print.